**Claude Managed Agents with URL media turned off**

A Claude Managed Agents session keeps running when **Allow images and PDFs by URL** is off. The agent continues without any image or PDF that has a `url` source, including one sent before the setting was turned off. Turning the setting on again does not give a dropped file back, so it must be sent again in a new message. This Claude Console setting is available only on the Claude API, Claude Platform on AWS, and Claude Models on Google Cloud (Anthropic managed).